The operations director at a shipping broker has a chatbot that explains customs rules well, but when a container is held, someone on her staff still has to work out what to do and carry it through. She wonders whether newer AI tools differ in kind or only in polish.

Anthropic's guide "Building Effective AI Agents" opens its executive summary with the distinction she is circling: "Generative AI answers questions. AI agents solve problems." An agent is a language model system that directs its own processes and tool use to finish a task. The guide argues that agents offer the potential to scale operations in ways current automation could never deliver, and it names three: open-ended problem-solving, dynamic decision-making, and complex multistep processes where the path forward isn't predetermined. Her held container fits the third description, since nobody knows the steps beforehand.